Each oncall job that @Claude does in Slack maps to a skill name. Setting up a team uses `oncall-init`; preparing a new incident channel uses `incident-init`. Investigating, monitoring alerts and triaging customer tickets all fall under `incident-investigate`. Status updates come from `incident-sitrep`, the write-up afterward from `incident-postmortem`, and the rotation change from `oncall-handoff`. Together these are the six skills of the claude-tag-oncall plugin in Anthropic's claude-tag-plugins repository.